A solar-panel sizing tool gives its quick-answer model a terse system prompt and two tools, and its design model a long prompt and six. Both sets are constants, so the developer assumes that preserved thinking is safe.

Constant per model is not enough on the Claude API. The prefix check verifies that the conversation behind a `thinking` block is unchanged. Whenever a model that runs this check reads blocks from another model that also runs it, a different prompt or tool set is a prefix break. Claude Opus 5.5 reading Claude Sonnet 5.5's blocks is such a pair.

Send the same `system` and `tools` to any two models where one checks the other's blocks. Any other model in the route can keep its own, provided that they stay unchanged across that model's turns. Per-model instructions can go in an appended `role: "system"` message.